# Memo to finance and engineering: where Claude can be bought and called

**From:** platform team
**Subject:** options after the prototype

The prototype reached Claude Opus 5.6 with a plain HTTP call to the Messages API at `https://api.anthropic.com/v1/messages`:

```bash
curl https://api.anthropic.com/v1/messages \
  -H "Authorization: Bearer $(ant auth print-credentials --access-token)" \
  -H "anthropic-version: 2026-10-21" \
  -H "content-type: application/json" \
  -d '{
    "model": "claude-opus-5-6",
    "max_tokens": 1024,
    "messages": [{"role": "user", "content": "Hello, Claude"}]
  }'
```

The bearer token is printed by `ant`, Anthropic's CLI. The version header is `2026-10-21`, and the JSON body holds `model`, `max_tokens` and `messages`.

Finance asked whether Claude could appear on a cloud bill that we already pay. Four offerings let a customer keep an existing account and billing.

**If the account is with AWS,** there are two choices. Amazon Bedrock is run by AWS and sits inside the AWS security boundary. Claude Platform on AWS is run by Anthropic, with charges going through AWS Marketplace. The names look alike, so purchase requests should state which one is meant.

**If the account is with Google Cloud,** the offering is Claude Models on Google Cloud. Anthropic or Google operates it, and Google Cloud does the billing.

**If the account is with Azure,** the offering is Microsoft Foundry. Its endpoints are Azure-native, and the charges come through the Azure Marketplace.

**Requested decision.** Finance names the account that should carry the cost. If the answer is AWS, engineering then decides between AWS and Anthropic as the operator.